A longtime customer who used to rely on the staff in a J.Crew store now shops mostly from home and wonders whether online suggestions would follow the same taste. J.Crew's Style Advisor, an AI stylist on JCrew.com that uses Claude and launched on November 12, 2026, applies the same styling principles a J.Crew stylist would use in a store. Those principles have a long history. For more than 40 years, J.Crew's stylists have built complete looks by balancing proportion, color and layering, and by pairing pieces in unexpected ways. Style Advisor is meant to bring that expertise online, so the customer gets J.Crew's point of view from the website.